**Why extra fields in a Claude Code rule do nothing**

Adding your own keys to the YAML block at the top of a `.claude/rules/` file produces neither an error nor an effect. Those keys don't reach Claude with the loaded rule either, since Claude Code strips the frontmatter before putting the rule into context. Only one field is read. It isn't required, it lists the glob patterns that limit the rule to matching files, and it can be written as a comma-separated string or as a YAML list. That field is `paths`.